Version 2.1.307 is the earliest Claude Code release that meets the setup requirements of Claude Models on Google Cloud (Anthropic managed). Run `claude --version` to see what you have and `claude update` to move to a newer one. For Python callers, the minimum is Python 3.10. Each of those two tools is needed only if you'll use it. Whichever route you take, have a Google Cloud project and the gcloud CLI installed before starting.